**Three levels of usage data in Claude Managed Agents: request, thread and session**

Usage in Managed Agents is reported at three levels of detail, and each answers a different question.

| Level | Where to read it | What it holds |
|---|---|---|
| One model request | `model_usage` in the `span.model_request_end` event | Token counts for that request |
| One thread | The thread's own `usage` | Per-thread `list_cost` and `active_seconds` |
| Whole session | The `session.usage` event, or the session object's `usage` field | Cumulative totals |

The request level is the finest. Its `model_usage` object exists for cost tracking and efficiency analysis and lists `input_tokens`, `output_tokens`, `cache_creation_input_tokens` and `cache_read_input_tokens`. Beside it, the event carries `is_error` and `model_request_start_id`. Turning these counts into money takes per-model prices; the price of a cache read, for instance, differs by model.

The thread level shows how cost is spread across the threads of a session. Those figures cannot be added up to rebuild the total, because the session's cost additionally includes session running time and every figure is rounded on its own.

The session level is the authoritative one. A `session.usage` event gives the cumulative token totals, `list_cost`, `active_seconds` and `server_tool_use` counts, and repeats the session's `budget` if one has been set. Its `list_cost` is an `{amount, currency}` object rounded to the nearest cent. Reading `usage` on the session object returns the same totals, which suits code that is not following events.

To find the request that used the most tokens, go to the request level. To state what the session cost, quote the session figure.